**Requiring the sandbox can switch off Claude's simulator tools**

After an organization requires the sandbox, developers on Claude Desktop v5.1231.0 or later may find that they can tap in the iOS Simulator pane (public beta, macOS) while Claude's simulator tools are off. The cause is a pair of keys set together in one place: `sandbox.enabled: true` plus `sandbox.allowUnsandboxedCommands: false`. That place is either server-managed settings on claude.ai, once the desktop app has fetched them, or the Mac. On the Mac, the `com.anthropic.claudecode` MDM profile counts, and the managed settings file counts when no such profile sets a policy key.